`effort: low` sets the effort level for the Field monitor template in Claude Managed Agents. It is not a top-level frontmatter key. It is nested inside the `model` object in `agent.md`, next to the `id` that names the model:

```yaml
model:
  id: claude-opus-5-6
  effort: low
```

Together the two keys make the template run on `claude-opus-5-6` at low effort.